`expiresAt()` is the accessor that reads a file's expiry from a `FileMetadata` object, the Anthropic Java SDK's record of a file in the Claude Files API. Its return type is an `Optional`. A file that has no expiry yields an empty one. Call it on results from `client.files()` with no beta header, which requires SDK 2.56.0 or later.

```java
FileMetadata meta = client.files().upload(
    FileUploadParams.builder()
        .file(Paths.get("/path/to/doc.pdf"))
        .build());
System.out.println(meta.expiresAt()); // empty: no expiry was set
```